Which Claude models hold on to reasoning from turn one when the conversation reaches turn ten? By default, nineteen of them retain returned thinking blocks from every prior turn: Claude Fable 5.2, Claude Mythos 5.2, Claude Opus 5.6, Claude Sonnet 5.6, Claude Opus 5.5, Claude Sonnet 5.5, Claude Haiku 5.5, Claude Fable 5.1, Claude Mythos 5.1, Claude Fable 5, Claude Mythos 5, Claude Mythos Preview, Claude Opus 5, Claude Sonnet 5, Claude Opus 4.8, Claude Opus 4.7, Claude Opus 4.6, Claude Sonnet 4.6 and Claude Opus 4.5.